**Reference: what an omitted or disabled `thinking:` does on Opus 4.7/4.8, Opus 5, Opus 5.5/5.6 and Sonnet 5.6 (PHP SDK)**

Leaving an argument out of `$client->messages->create(...)` is still a choice, and for `thinking:` in the Anthropic PHP SDK the result of that choice depends on the model. Extended thinking is the reasoning Claude performs before it answers; adaptive thinking is the mode in which Claude sets the timing and amount of that reasoning itself. Effort is a level set through `outputConfig:`.

| Model | `thinking:` omitted | `['type' => 'disabled']` | Default effort |
|---|---|---|---|
| Claude Opus 4.7, Opus 4.8 | No thinking | (not covered here) | (not covered here) |
| Claude Opus 5 | Adaptive thinking runs | Accepted at effort `high` or lower; 400 with `xhigh` or `max` | `high` |
| Claude Opus 5.5, Opus 5.6, Sonnet 5.6 | Adaptive thinking runs | 400 at every effort | `medium` |

Three readings of the table matter in practice.

First, a request with no `thinking:` argument changes meaning between Opus 4.8 and Opus 5. The older model answers without thinking, while Opus 5 behaves exactly as if `['type' => 'adaptive']` had been sent.

Second, Opus 5 has thinking on by default but still lets you switch it off, provided the effort stays at `high` or below. Opus 5.5, Opus 5.6 and Sonnet 5.6 have no off switch: thinking is always on, and a thinking budget draws a 400 just as `disabled` does.

Third, the way to get deeper or lighter reasoning from Opus 5.5, Opus 5.6 and Sonnet 5.6 is the `outputConfig:` effort. Code that never sets it gets `medium` on those three models and `high` on Opus 5.